After letting Claude look things up online for a gardening advice app, a freelance programmer finds that his Python display code no longer fits. He wrote it to expect one piece of text, but the replies from Claude on Google Cloud's Vertex AI now arrive in several different parts.

This is how Claude's built-in web search tool responds. A response that uses the tool contains several types of blocks:

- `TextBlock` holds Claude's explanation of what it is doing.
- `ServerToolUseBlock` shows the exact search query Claude used.
- `WebSearchToolResultBlock` contains the search results.
- `WebSearchResultBlock` is an individual search result with a title and URL.
- `CitationsWebSearchResultLocation` gives specific text citations supporting Claude's statements.

His display code should handle these types separately, for example by showing text blocks as regular content and search results as a reference list at the top.